**Filtering auto mode rules sent by the control plane**

Operators of a Claude Code self-hosted runner, in public beta for Team and Enterprise plans, decide which auto mode classifier rule lists from the control plane reach their sessions. The default value, `no-allow`, applies `environment` and `soft_deny` and holds back `allow`, though an `environment` entry can still make the classifier allow more. Choosing `all` lets every list through. Choosing `none` blocks them all, which also drops the `soft_deny` restrictions. Any other value prevents the runner from starting. From v2.1.295, set the choice with `--server-auto-mode-lists <mode>` or `SELF_HOSTED_RUNNER_SERVER_AUTO_MODE_LISTS`.